**Sending an event to an active session**

To send events to a session that is still active, meaning it has not been archived, a person in the Claude Console uses a permission that belongs to the Admin role. This differs from viewing session traces, which the Developer role can do. Sending events does not appear among the Developer role's permissions.